The detail sidebar is a 200px column on the right side of the issue detail panel in the Canopy build plan, which specifies a JIRA-like app and is stored in Anthropic's archived repository anthropics/riv2025-long-horizon-coding-agent-demo. Its labeled fields are Assignee, Reporter (usually read-only), Priority, Labels, Sprint, Epic, Story Points, Due Date, Components and Time Tracking. Time Tracking covers an estimate, time spent and a log work button. Custom fields appear if any are defined, and the created and updated timestamps sit at the bottom.